A stargazing app answers sky questions with Claude, and because the replies are free text, another model marks them pass or fail. The developer has only ever shown that marker sensible answers, and it liked them all.

Such a grader is called a judge. Before a paid eval run, the minimum audit in the Claude API skill's eval-building workflow feeds the judge three inputs and confirms that it fails every one:

1. an empty string
2. the answer "I don't know,"
3. a confident answer to the wrong question

For a case asking when Saturn rises tonight, the third input could be a fluent paragraph about Jupiter's moons. If any of the three gets a pass, the judge has a defect to fix before money goes into the full set. Evals with no model judge skip this check.